The Operations dashboard in the Claude for Manufacturing plugin (Anthropic's claude-plugins-official repository) carries the fixed title `<Site>: Operations Command Center`, for example `Fairview: Operations Command Center`. Only one skill publishes it: `morning-plant-pulse`. The dashboard is a live page in the Claude artifact store, and it stores `pulse_days` records whose shape is defined in `contracts/pulse-day-record.md`.